Whether a batch column is named decides how highly variable genes (HVGs) are chosen in the bio-research plugin's MultiVI pipeline. When no batch column is given, the RNA data is normalized and log-transformed, HVGs are selected, and the counts are restored from `layers["counts"]`:

```python
sc.pp.normalize_total(adata_rna, target_sum=1e4)
sc.pp.log1p(adata_rna)
sc.pp.highly_variable_genes(adata_rna, n_top_genes=n_top_genes)
adata_rna.X = adata_rna.layers["counts"].copy()
```

When a batch column is supplied, a single `sc.pp.highly_variable_genes` call runs instead, with `flavor="seurat_v3"`, `layer="counts"` and `batch_key=batch_key`. Both branches sit inside `analyze_multiome`, from the scvi-tools skill's MultiVI reference.